While preparing a list of what staff have added to their Claude setup, an operations manager at an architecture studio sees `anthropic-skills` among the plugin names. She is about to ask the team who rolled it out.

The question probably has no answer. In results from the Claude API endpoint `GET /v1/organizations/analytics/plugins`, which reports plugin installs and invocations and requires an API key with the `read:analytics` scope, the `plugin_name` value `anthropic-skills` is usually not a plugin that members installed.

That row collects use of skills that the Claude desktop app adds to some of the Cowork and Claude Code sessions it runs. Examples are Anthropic's built-in skills and skills enabled on a member's account. For her inventory, she should read the row as skill use in those desktop app sessions, and she should not assume that anyone chose to install something with that name.